The `refuse` value of Claude Desktop's `sshHostSandboxUnavailable` key has Claude Code check the sandbox when it starts on an SSH host, so a sandbox can pass that check and fail later. In that case the session starts with no card. Each shell command that would run in the sandbox fails or is refused. The fix is for the host's administrator to repair the sandbox.